**The sign-in server's address isn't in a private range**

Out of the box, an MCP tunnel proxy in Claude Enterprise allows the RFC 1918 private ranges, which leaves out an authorization server at any other address. Allow it with the tightest range that contains the address, and write down the ranges of your existing servers in the same list, because the default stops applying once you supply your own. That list is `upstream.allowed_ips`. Docker Compose deployments keep it in `config/mcp-proxy.yaml`, and chart-based deployments keep it under `gateway.config`.